The Braze connector is listed in the Claude marketplace at claude.com/marketplace/plugins/braze. Its listing names Braze marketers as the intended users and gives three uses: answering questions, analyzing trends, and providing insights. The connector supplies Claude with Braze tools across 16 categories, and the listing carries an "Add to Claude" link for adding it.